**Q: One of my staff hit a limit mid-task in Claude for Government. If I reset it or move him to another seat tier, how long does he have to wait?**

He doesn't have to wait. Most changes in the Claude for Government organization admin portal take effect immediately. Changing a user's seat tier, updating a spend limit, or resetting a user's rate limits applies to that user's very next request, so he can simply try again once you've made the change.

The word "most" matters. Don't assume the next-request timing for settings on the Config page, such as which products members get: when those reach your users' Claude applications is a separate question.